A wedding videographer has started handing tasks to an AI assistant on impulse, whenever she is tired. Some of those handoffs helped. Others she regretted, and she has no method for telling the two apart in advance.

The outer loop in the Claude Academy course "AI Fluency for creative work" is meant for real decisions like hers. It joins two competencies of the AI Fluency Framework and is called the Delegation-Diligence loop. The course uses it to break down when and how to apply AI to creative work. The same part of the course names common pitfalls of using AI in creative practice and builds the habit of recognizing when to step back and not delegate. The videographer would point the loop at one actual choice in her work.